# Interface checklist for an app built on the Claude Agent SDK for TypeScript

An app that shows agent sessions to people has to present what the SDK reports. Each item ties one screen to the release that affected it.

- **Session list.** Version 0.3.325 added `archiveSession()` and `unarchiveSession()`. Sessions returned by `listSessions()` and `getSessionInfo()` gained an `archived` field in the same release. Use the field to split active sessions from archived ones, and offer a restore action that calls `unarchiveSession()`.

- **Approval prompt.** The `canUseTool` callback receives both a `description` and the tool's `input`. Secret masking in `description` was improved in 0.3.326, and `input` stayed as it was. A prompt or log that prints `input` gets no benefit from the better masking.

- **Undo action.** A button backed by `rewindFiles()` should not promise a full restore. On macOS, Linux and WSL, 0.3.326 made the function leave some files untouched when the sandbox is on and report them as skipped. List those files for the user.

- **Subagent status line.** Progress summaries for subagents depend on more than the `agentProgressSummaries` option. When `CLAUDE_CODE_DISABLE_AGENT_PROGRESS_SUMMARIES` is `1`, none are produced even with the option at `true`. This override, announced with 0.3.323, has worked since 0.3.318. Give the status line a fallback text for the case where no summary arrives.